Lean, layered CLAUDE.md files are Anthropic's recommendation for large codebases in Claude Code. CLAUDE.md files are context files that Claude reads automatically, and it loads them additively as it moves through the codebase. The root file gives the big picture and should hold only pointers and critical gotchas, while subdirectory files carry local conventions. The reasoning, from Anthropic's May 14, 2026 article, is that Claude's help is bounded by its ability to find the right context: loading too much into every session degrades performance, and loading too little leaves Claude navigating blind.